**Q: A colleague says I can open the protocol text that the clinical-trial-protocol skill drafts and edit it by hand. True?**

Your colleague is right. In the clinical-trial-protocol skill from Anthropic's anthropics/healthcare repository, Steps 2, 3 and 4 save their output as markdown waypoints, meaning stored files in the `waypoints/` directory. They are human-readable, and users can edit them directly:

- Step 2 writes `02_protocol_foundation.md` (sections 1-6).
- Step 3 writes `03_protocol_intervention.md` (sections 7-8).
- Step 4 writes `04_protocol_operations.md` (sections 9-12).
- Step 4 also writes `02_protocol_draft.md`, the concatenated complete protocol.

The individual section files are preserved alongside the concatenated draft for easier regeneration.